**Q: Which Claude Code slash commands complete their arguments with Tab, and what does Enter do in those menus?**

Version 2.1.335 of Claude Code, released December 3, 2026, added Tab completion for the arguments of six commands: `/model`, `/effort`, `/mcp`, `/advisor`, `/tui` and `/color`.

The release also set a rule for the Enter key. In those six commands, and in the `/plugin` and `/config` menus, Enter runs what you typed unless you arrow to a row. So Tab completes an argument, the arrow keys pick a row from the menu, and pressing Enter without arrowing submits your own text as written. `/plugin` and `/config` were named for the Enter behavior, not in the Tab completion list.